A parser for Cowork setting changes returned by the Claude Compliance API endpoint `GET /v1/compliance/activities` can rely on `actor` being present, in a form such as `UserActor`, `APIActor` or `UnauthenticatedUserActor`. It should treat `type`, `id`, `created_at`, `organization_id` and `organization_uuid` as optional. That layout holds for `org_cowork_enabled`, `org_cowork_disabled`, `org_cowork_remote_enabled`, `org_cowork_remote_disabled`, `org_cowork_mcp_always_allow_enabled`, `org_cowork_mcp_always_allow_disabled` and `org_cowork_otlp_settings_updated`.